**I maintain our launcher for Claude Code on SSH hosts. My notes say it has 15 seconds to answer Claude Desktop's auth check for `/resume` on Amazon Bedrock. Still right? And can it print its own status output?**

The 15-second limit applies before Claude Desktop 7.37095.0. From that version, the launcher must answer these arguments within 33 seconds:

```
auth status --json
```

It answers by passing those arguments on, and it must print no `{` or `}` of its own to standard output, so keep braces out of anything it prints there.

Claude Desktop checks the provider this way at three points when resuming a host-saved session: before it lists sessions, when the user selects one, and at the first message.